**Q:** Our Go dashboard filters by RBAC group and uses daily buckets with no end date. I added grouping by project, and now it returns `400`. Why?

**A:** The request breaks two rules for grouping by project or project tag in the Usage and Cost Analytics API (beta header `analytics-usage-cost-2026-08-24`). First, it can't also filter with `rbac_group_ids` (`RBACGroupIDs` in Go) or group by `rbac_group_id`, so remove that filter. Second, `ending_at` (`EndingAt`) is required once the request sets `time_bucket_width` (`TimeBucketWidth`), even to `1d`. It's also required if the request groups by another dimension, meaning anything except `claude_project_id`, project tags, `cost_type`, and `token_type`. Either problem alone returns a `400` error, so fix both.